**Q:** I'm opening a ticket with Anthropic support about a call that fails from our Go service. All I have is `err`. Is there anything in it that identifies the request?

**A:** If the Claude API answered with a non-success status code, there is. In that case the Anthropic Go SDK returns an error of type `*anthropic.Error`, and its `RequestID`, taken from the response headers, is the value that helps when troubleshooting with Anthropic support. The same error also holds the `StatusCode`, the `*http.Request`, the `*http.Response`, and the JSON of the error body, much like other response objects in the SDK.

```go
var apierr *anthropic.Error
if errors.As(err, &apierr) {
	fmt.Println(apierr.StatusCode, apierr.RequestID)
}
```